A site reliability engineer is browsing Anthropic's GitHub repository anthropics/oncall-kit and opens `test-fixtures/corpus/threads/INC-2014.md`. It reads like a real chat log: an `mq-stall` alert fires on 2026-05-16 at 22:40, Dan Kovac reports a queue frozen for 25 minutes, and Priya Shah proposes evicting a pull request and capping retries at 3. She wonders whether she can cite it in a talk as an outage that actually happened.

She cannot, because the thread is invented. Its heading says so directly:

```
# INC-2014 — 2026-05-16 (FICTIONAL — test fixture)
```

The file is sample data in the kit's `test-fixtures` folder and records no real incident. If she mentions it in her talk, she should call it a fictional test fixture from the On-Call Kit.